**Q: My instinct is to pack the feedback brief with every supporting quote so nobody can argue with it. Should I ask Claude Cowork to list them all under each theme?**

Ask for the single best one. In a roadmap review, one strong customer quote does more than a wall of evidence. Add a phrase like "pull the best verbatim for each" to your feedback synthesis prompt, where a verbatim is a customer's exact words. Claude picks the strongest line for each theme and links the rest underneath, so the other evidence is still there for anyone who wants to check it.